**How can one job catch new, changed and deleted chats together?**

*I'd sketched three separate pollers against the Compliance API, which feels like overkill.*

A single paginated loop does it. Leave `user_ids[]` off, so List chats includes every chat your key covers, and sort with `order_by=updated_at`. A time bound is optional:

```bash
curl --fail-with-body -sS -G \
  "https://api.anthropic.com/v1/compliance/apps/chats" \
  -H "x-api-key: $ANTHROPIC_COMPLIANCE_ACCESS_KEY" \
  -H "anthropic-version: 2026-10-21" \
  --data-urlencode "order_by=updated_at" \
  --data-urlencode "updated_at.gte=2025-06-01T00:00:00Z" \
  --data-urlencode "limit=100"
```

This combination is the recommended export method for a Claude Enterprise organization. The loop picks up new chats, chats that received new messages and chats deleted in claude.ai, for every user, and you never have to enumerate users beforehand.